Anyone asking which build the Zoom plugin's Unreal Engine guidance was checked against can find the answer in the validation snapshot of its Meeting SDK Unreal Guide. The engine version named there is `UE v5.4.3`, and the locally checked Zoom Meeting SDK package included a sample project. That package is identified as `zoom-meeting-sdk-unreal-engine-6.1.5-full`. The Zoom plugin is partner-built and is published in Anthropic's `knowledge-work-plugins` GitHub repository.